Three Claude API features, namely batch processing, the Files API and token counting, are unavailable in Claude for Foundation Models. The beta Swift package makes Claude usable as a model in Apple's Foundation Models framework and passes along only what Apple's provider protocol can represent. None of the three has a representation there. An app for iOS 27, macOS 27, visionOS 27 or watchOS 27 (all in beta) that requires one of them cannot obtain it from this package.